# Worked Example: A Class II Implant in the clinical-trial-protocol Skill

Suppose a researcher runs Anthropic's clinical-trial-protocol skill, from the anthropics/healthcare repository, on a hypothetical Class II device meant to stay implanted for more than 30 days.

**Searching for predicates.** Class II sends Claude to the 510(k) Research Track (Step 2A.3b), which serves Class I/II devices with predicates. Claude is instructed to query FDA's 510(k) Database by device type and report the action to the user, as in the skill's sample status line:

```
🔍 Searching 510(k) Database for predicates...
```

From the results it should keep 3-5 recent predicates, preferring similar indications and the last 5-10 years. For each one it fills in K-number, device name, manufacturer, clearance date, indications for use, design, materials and mechanism. It adds whether clinical data was required (with type and sample size) and which bench, animal or human studies were done.

**If no predicates appear.** The skill then says to consider the De Novo Research Track (Step 2A.3c) for novel devices. The De Novo Database can be searched by device type or by a similar mechanism. Relevant grants supply the DEN number, device name, Class I or II decision, special controls for Class II, required study designs and sample sizes, and why the risk was judged low-moderate.

**Risk.** An implant lasting beyond 30 days is a Significant Risk (SR) signal on its own. The other signals are life support, substantial importance to diagnosis or treatment, and possible serious injury or death from failure. Claude also matches how similar devices were classified.

**Consequence.** An SR determination requires FDA IDE (Investigational Device Exemption) approval plus IRB (institutional review board) approval. A Non-Significant Risk (NSR) result would need IRB approval alone. Neither outcome from the skill is an official FDA or IRB determination.